Late in a deployment, a support engineer finds that the sound service on a customer's Linux host refuses to come up, so their Zoom-based app gets no raw audio. He wants a quick reset sequence to try first.

The Zoom plugin's troubleshooting guide for the Zoom Video SDK on Linux (in the anthropics/knowledge-work-plugins repository) lists "PulseAudio not starting" as a common issue. Its fix has three steps: stop any existing instance, start fresh, then check the status.

```bash
pulseaudio --kill

pulseaudio --start

pulseaudio --check
```

`pulseaudio --kill` ends the instance that may already exist, `pulseaudio --start` launches a new one, and `pulseaudio --check` reports on it. Getting it running matters because the guide states the SDK's raw audio callbacks will not work without PulseAudio.